While defining an agent that researches vintage synthesizers for a collectors' marketplace, a developer types "Synth researcher" as its summary and moves on. The same definition plays two roles, though: it runs a whole inquiry, and it also serves as the helper that investigates one instrument.

An agent in Claude Managed Agents (beta) that has `{"type": "self"}` in its roster can be spawned as a copy of itself. Its `description` field can state both the overall job and what a copy should own. A general research assistant, created with the Python SDK, words it this way:

```python
agent = client.beta.agents.create(
    name="Research assistant",
    description="Researches a question end to end. A copy can be spawned to own one well-scoped sub-question.",
    model="claude-opus-5-6",
    system="Delegate independent sub-questions to copies of yourself. Start a workflow run when dozens of sources need reading.",
    multiagent={"type": "multiagent_20261001",
                "subagents": {"type": "enabled", "predefined_agents": [{"type": "self"}]},
                "workflows": {"type": "enabled"}},
)
```

For the marketplace, the second sentence could scope a copy to one instrument model.